**Seeing how one agent memory changed over time**

To trace the changes made to a single memory in a Claude Managed Agents memory store (beta), request the store's history filtered by that memory's ID. The most recent change comes back first, and each entry reports its own `id` along with the `operation` it records. These entries are memory versions, the immutable snapshots written on every mutation. In the Python SDK, with `store` and `mem` as previously fetched objects, the method is `memory_versions.list` and the filter is `memory_id`:

```python
versions = client.beta.memory_stores.memory_versions.list(
    store.id,
    memory_id=mem.id,
)
version_id = versions.data[1].id
```

Because ordering is newest first, index `1` holds the second most recent version.